A database-operations agent on `claude-opus-5-5` restores backups with a shell command through the bash tool. A restore takes many minutes, and the on-call engineer can't ask Claude anything until it ends.

Async tools on the Messages API let Claude keep working during a slow call, but calls to Anthropic-schema client tools, bash included, can't be async. The fix is a custom tool for the slow command, declared next to the wait tool:

```json
"tools": [
  {
    "name": "restore_backup",
    "description": "Restore one database from backup. A run takes minutes.",
    "input_schema": { "type": "object", "properties": { "database": { "type": "string" } }, "required": ["database"] }
  },
  { "type": "wait_20261101", "name": "wait" }
]
```

The application starts the restore, answers the call with a `tool_result` whose `status` is `"running"`, and sends a second result for the same `tool_use_id` when the restore ends. The bash tool can stay for quick commands, which get ordinary results.